**Claude Desktop popped up "Apply settings from your organization?" when I opened it. Can I close it and keep working without those settings?**

No, closing it quits the app. The dialog opens when your organization's bootstrap server (the endpoint that supplies your configuration) first delivers a value that needs your consent, such as a credential helper command. It lists each pending value, and nothing in that response takes effect while the dialog waits, including the settings that need no approval.

Clicking **Allow** records your approval and applies the whole response. Clicking **Quit**, pressing Esc, or closing the dialog quits Claude Desktop, and it asks you again the next time it opens.